**Rebuilding a credential from notes, not from the archive**

Anyone who plans to copy settings out of an old credential after archiving it will find gaps. The requested OAuth scopes, the account identifier and the organization's issuer URL all come back without a value. In Claude Managed Agents those are the `scope`, `aud_tenant` and `issuer` fields (`Scope`, `AudTenant` and `Issuer` in C# and Go) of a `wag` credential, used for workload authorization grants in beta. The safe order is to note the values first, archive second, and create the replacement last.